**Which field do I set so a brand-new Bedrock agent pauses for a person's OK before a toolset runs anything?**

There are two places, not one. In Claude Managed Agents on Amazon Bedrock (beta), a permission policy decides whether a tool call runs or waits, and this value makes calls wait for approval:

```json
{"type": "always_ask"}
```

Put it in the toolset's `default_config.permission_policy` (Java, PHP: `defaultConfig.permissionPolicy`; C#, Go: `DefaultConfig.PermissionPolicy`). Then go through the toolset's per-tool `configs` list (C#, Go: `Configs`) and put it on every entry that names a different policy, since an entry's policy overrides the toolset's. Because your agent doesn't exist yet, include both settings in the request that creates it.